**Is there a concrete example of HubSpot using Claude Code on a big migration?**

The example given in HubSpot's Claude case study is the company's 2025 rebranding. During that rebranding, HubSpot teams used Claude Code to accelerate a frontend migration. According to the case study, the migration would otherwise have required months of manual work. Migrations had been one of HubSpot's stated problems before Claude: engineers spent significant hours on them and on maintenance, and a distributed codebase of thousands of interacting services slowed large-scale migration work down.